**Q: My understanding is that a Claude Managed Agents session can't work on two graded goals in parallel. True? If so, how do I run a multi-stage job, and can I still nudge the agent midway?**

That's true: a session runs only one outcome at a time, an outcome being a task defined with `user.define_outcome` and graded against a rubric. Outcomes can be chained, though. Wait for the prior outcome's terminal event, then send a new `user.define_outcome` for the next stage.

Nudging still works, because outcome sessions accept `user.message` steering. Stopping the agent has a consequence for grading: sending `user.interrupt` marks the current evaluation `interrupted`.